Where do the dollar figures come from? A developer tuning a Claude-powered board-game rules explainer moved the work to a machine that has only the lite report and wonders how to fill in the cost columns.

In the Claude API eval hill-climbing loop (`/claude-api hillclimb`), the status table's `$/run` and `spend` columns both come from a value called `cost_usd`. It can be obtained in two ways. When the full report viewer is on disk, the viewer derives `cost_usd`. When it is not, whoever runs the loop computes `cost_usd` from each result row's `model` × `usage`.

For the rules explainer, that means going through the rows of each round's `vN/results.jsonl`, working out the cost from the model and usage recorded on each row, and filling the two columns from the result.